Every tool confirmation in Claude Managed Agents is a two-way choice: the call is allowed or it is denied, written as `'allow'` or `'deny'` in the `result` field of `user.tool_confirmation`. A denial may carry an explanation that reaches the agent, while an approval may not. That explanation goes in `deny_message`, and it can be left out. Two TypeScript event objects show the valid shapes:

```ts
{ type: 'user.tool_confirmation', tool_use_id: event.id, result: 'allow' }
{ type: 'user.tool_confirmation', tool_use_id: event.id, result: 'deny', deny_message: 'The reviewer rejected this command.' }
```